**How can I print a header when Claude's stream switches from reasoning to the answer?**

*I stream summarized thinking from the Claude API in Python, and both parts run together in my terminal. What tells me a new part has begun, and which part is first?*

Watch for `content_block_start`. That event fires when a content block opens, and `event.content_block.type` tells you its kind, such as `thinking` or `text`. Within the loop over events from `client.messages.stream(...)`, print it as a label:

```python
if event.type == "content_block_start":
    print(f"\n[{event.content_block.type}]")
```

When Claude thinks, the thinking block carrying the summary precedes the text block carrying the answer, so you see `[thinking]` and later `[text]`. Claude can also skip thinking, in which case the stream opens with text.